Before creating a bucket for a hotel concierge chatbot built on Claude, an infrastructure engineer wants a list of what Anthropic might put in it. He had assumed it would hold one thing, a plain log of chats.

With customer-owned storage in Enterprise Frontier Safeguards (EFS), which is in beta, three categories of data can go into a bucket in the customer's own cloud account:

- **Sealed Safety Data:** prompts, responses, and model reasoning, encrypted in Anthropic's format.
- **Transcripts:** readable copies of a prompt and response, for the team to read.
- **Safety Correspondence:** Safety Cases, Safety Notices, and the customer's Safety Case Responses.

The chat log he pictured matches only the Transcript category. His inventory for the concierge bot needs three rows, one for each category.